Melio's plugin for Claude supports looking up both bills and payments in a connected Melio account. A user can search by vendor, amount, status, or date, and can see totals for a time period of their choosing. The results appear as cards right in the chat, which lets the user review the details at a glance.